"test2" is what a developer at a wedding-venue booking site nearly typed when labelling the private connection to the calendar MCP server. A teammate who configures the Claude agents will later have to pick that connection from a list.

The label deserves a moment's thought. For MCP tunnels on Claude Platform, a research-preview feature that routes traffic to MCP servers in a private network, the name is required and identifies the tunnel in three places: the tunnel list, the detail page, and the agent MCP server picker.

To set it, an organization admin opens the **MCP tunnels** page in the Claude Console, clicks **New tunnel**, and enters the name, for example "venue-calendar", in the **Create tunnel** dialog box. Clicking **Create tunnel** provisions the tunnel and opens its detail page. The tunnel shows up in the agent picker only once a CA certificate is registered on it.